**The Bedrock Mantle client**

The Bedrock Mantle client is part of Anthropic.Bedrock, the Amazon Bedrock package of the Anthropic C# SDK. Version 0.2.0, released on 2026-04-07, created it. One week later, version 0.4.0 (2026-04-14) changed the Mantle client to use an auth header. Both changes were listed as Bedrock features.